Priya runs a coding agent on a cloud virtual machine and lets it reach a vendor's wildcard domain. She worries that whoever controls a subdomain could point it at the machine's credential endpoint. Anthropic Sandbox Runtime (srt) guards against this with its resolved-address check: before dialing an allowed hostname directly, the proxy resolves it once and drops any address in a denied set. That set includes:

- loopback: `127.0.0.0/8`, `::1`
- unspecified: `0.0.0.0/8`, `::`
- link-local: `169.254.0.0/16`, `fe80::/10`
- multicast: `224.0.0.0/4`, `ff00::/8`
- broadcast
- cloud instance-metadata and platform endpoints that live outside link-local: `100.100.100.200`, `168.63.129.16`, `192.0.0.192`, `fd00:ec2::/32`, `fd20:ce::254`, `fd00:c1::a9fe:a9fe`, `fd00:42::42`

The check exists because srt's domain lists match by name, and the owner of a permitted name's DNS decides where it resolves. If no address survives, the connection is refused like any other policy denial.